**Commit message: build PHP toolset overrides from per-tool types**

*Summary:* construct the `web_fetch` entry of our Claude Managed Agents toolset with its own config class.

*Why.* Our PHP code dates from an SDK in which all built-in tools shared one config type for the `configs` list, the per-tool overrides of `agent_toolset_20260401`. The typed SDKs now model an entry as a member of a union that has eight members, one for each built-in tool, discriminated by `type`. In PHP, `configs` is that union itself, so every entry has to be created from the type for its tool.

*Change.* The entry that disables URL fetching is now:

```php
BetaManagedAgentsWebFetchToolConfigParams::with(enabled: false)
```

*Other repositories.* The same requirement holds for Go, Java and C#. Our C# scheduler needs the equivalent edit, which reads:

```csharp
new BetaManagedAgentsWebFetchToolConfigParams { Enabled = false }
```

The Python provisioning script and the TypeScript dashboard need nothing. In Python, TypeScript and Ruby, dicts and hashes that carry just `name`, `enabled` and `permission_policy` are unchanged.

*Note for reviewers on `type`.* Although the union is discriminated by `type`, raw requests are not obliged to send it. Its value matches `name`, and the server infers it when a request leaves it out. It is always present in responses, which is why the updated response fixtures show both keys for this tool, `"name": "web_fetch"` and `"type": "web_fetch"`.

*Follow-up.* If a job later needs to read URLs, enable the tool on this same entry. Entries for `web_fetch` and `web_search` also accept web settings, so the restriction to known sites would go there.